**The MCP tunnel setup component and the tunnel domain**

The setup component of a Claude Enterprise MCP tunnel stack can create the proxy's server certificate and its certificate authority, but it can't detect a wrong tunnel domain. For that reason, the engineer asks an Owner to compare the configured tunnel ID and domain with the tunnel's page in claude.ai. Those values are in `.env` for Docker Compose and in `values.yaml` for Helm.